The constructor `anthropic.Anthropic(...)` and the method `with_options()` are the two places where the Anthropic Python SDK accepts `timeout` and `max_retries`. Values given to the constructor configure the client. Values given to `with_options()` override those settings for a single Claude API call, and the client is not mutated.

```python
import anthropic

client = anthropic.Anthropic(timeout=20.0)

client.with_options(timeout=5.0, max_retries=5).messages.create(
    model="claude-opus-5-6",
    max_tokens=1024,
    messages=[{"role": "user", "content": "Hello"}],
)
# client still has its 20-second timeout
```